**How does a Claude for Manufacturing skill know whether a dashboard already exists, and what does it do the first time?**

The skill looks first at the `## Dashboards` line on the Open work page, where dashboard URLs are saved. Next it uses the `Artifact` action `list` and matches the exact title. On the first run it creates the dashboard with an `Artifact` publish, passing the HTML file, `capabilities: {db: {}}` and the fixed `title`. The returned URL is saved to the `## Dashboards` line. Finally the skill calls `open` on the dashboard so that the person sees the dashboard and not the Open work page.